**Briefing: events and message content in Claude Managed Agents sessions**

**Session-level events.** The beta Sessions API for Claude Managed Agents offers three event operations on a session. List Events is `GET /v1/sessions/{session_id}/events`. Send Events uses that same path with `POST`. Stream Events is `GET /v1/sessions/{session_id}/events/stream`.

**Thread-level events.** A session can have threads, each addressed by a `thread_id`, and a single thread's events can be read separately. List Session Thread Events is `GET /v1/sessions/{session_id}/threads/{thread_id}/events`. Stream Session Thread Events is `GET /v1/sessions/{session_id}/threads/{thread_id}/stream`.

**A path difference to note.** Both list routes end in `/events`, but the stream routes diverge. The session's stream adds `/stream` after `/events`. The thread's stream places `/stream` straight after the thread ID, so it cannot be derived by appending `/stream` to the thread's list route.

**Start event previews.** `BetaManagedAgentsStartEventPreview` has two variants. One is `BetaManagedAgentsAgentMessagePreview` and the other is `BetaManagedAgentsAgentThinkingPreview`, so code that accepts this type has two cases to handle.

**System message content.** A system message that comes in the middle of a conversation carries its content in `BetaManagedAgentsSystemContentBlock`. This block is text-only. Its `type` is always `"text"`, and its `text` string has a minimum length of 1, which rules out an empty string. A block of this shape looks like the following, where the wording is illustrative:

```json
{
  "type": "text",
  "text": "Keep replies short from this point on."
}
```